SEP-1400 (Semantic Versioning) proposes replacing the date-based revision identifiers of the Model Context Protocol (MCP) specification with semantic versioning. It concerns how revisions are numbered, whereas SEP-2596 (created 2026-04-17) concerns how features within a revision are retired. Since SEP-2596 measures its removal window from a revision's release rather than from a revision's identifier, it applies unchanged whether revisions are dated or semantically versioned.